Memory errors fill a service's logs, and a platform administrator is about to give the container more room. A colleague asks whether the cluster actually stopped the process or whether the program hit a ceiling of its own.

That question is the first triage step in the sample out-of-memory (OOM) runbook in Anthropic's claude-cookbooks repository, `managed_agents/example_data/sre/runbooks/oom.md`, which is example data for the Claude Managed Agents cookbooks. The step reads: "Confirm the kill is the kubelet OOM killer (exit 137) and not an application-level limit."

The evidence to look for is the container's exit code, since the runbook ties exit 137 to the kubelet OOM killer in Kubernetes. This check comes ahead of the other three steps, which all concern the container's memory settings in the deployment manifest. Once the kill is confirmed, the administrator moves on to reading the memory limit there.